Before planning to have messages or alerts pushed into an open Claude Code session, check how you sign in. A claude.ai login or a Console API key qualifies, while access through Microsoft Foundry, Amazon Bedrock or Google Cloud's Agent Platform does not. Check too that feature-flag fetching has not been turned off and, if you belong to a Team or Enterprise organization, that the organization has explicitly enabled the feature. These conditions govern channels, the research preview feature in which an MCP server delivers events to the session.